**Apify plugin for Claude**

Apify is listed as a plugin in the Claude marketplace on claude.com, and its page carries an "Add to Claude" link for adding it. The listing sums up the plugin in a single line: "Extract data from any website with thousands of tools." That wording is the listing's own description. The tools in question, which Apify calls Actors, are meant for web scraping, crawling, data extraction and web automation.